A machine may already hold work from before the Baton plugin for Claude Code was installed. Bringing that work into Baton's structure means sorting it into categories, placing it in task folders and rebuilding the logbook that each task carries. The skill for this is `baton-inventory`. Its two intended occasions are a single run just after installation and a request to locate past work.